**Q: Which span tells me a resource was attached to a session? I tried `anthropic.sessions.resources.create` in our OpenTelemetry backend with no luck.**

The method is named `add`, so search for `anthropic.sessions.resources.add`. Claude's Sessions API has five resource endpoints, and the Anthropic SDK and the Claude API emit a span for each:

| Span | Endpoint |
| --- | --- |
| `anthropic.sessions.resources.add` | `POST /v1/sessions/{session_id}/resources` |
| `anthropic.sessions.resources.list` | `GET /v1/sessions/{session_id}/resources` |
| `anthropic.sessions.resources.retrieve` | `GET /v1/sessions/{session_id}/resources/{resource_id}` |
| `anthropic.sessions.resources.update` | `POST /v1/sessions/{session_id}/resources/{resource_id}` |
| `anthropic.sessions.resources.delete` | `DELETE /v1/sessions/{session_id}/resources/{resource_id}` |

The first two act on the collection, and the other three act on one resource by its ID.